**Questions and answers on Delegation and Diligence**

*What do the four Ds stand for?*
They are Delegation, Description, Discernment, and Diligence, the dimensions of the 4D Framework taught in Claude Academy's AI Fluency for Small Businesses course.

*Which dimension covers telling the model what I want?*
That is Description, which means communicating the vision so the model can act on it. Deciding whether the job is worth handing to AI at all comes earlier and belongs to Delegation.

*How does Discernment differ from Diligence?*
Discernment is judging what came back and feeding that judgment forward. Diligence is verifying, attributing, and owning the final product.

*Why are Delegation and Diligence described as a loop?*
Together they form the outer loop around every AI interaction. You decide upfront what is right to hand off, and afterward you take responsibility for what comes back. The work between those two points is done by Description and Discernment.

*What does taking responsibility involve in practice?*
Ask whether AI got it right and whether you are owning the result. Then verify the output against what you know, be transparent about AI's role, and stand behind what you use. Transparency extends to customers.

*If an AI approach gave a good result once, can I simply trust it from then on?*
The course recommends building validated approaches instead of relying on blind trust. When an approach works, document it so that you can replicate it next time. An owner who gets a useful summary of an inventory list, for example, would write down what worked and follow those notes on the next list.